The Scalable Capital plugin, listed in the Claude marketplace on claude.com, includes tools related to savings. Among them are:

```
get_overnight_summary
list_overnight_transactions
get_fixed_term_account
list_fixed_term_accounts
get_savings_plan_config
```

These correspond to features the plugin's listing describes: reviewing Overnight Savings and fixed-term accounts, and managing savings plans, once the user has authorised Claude's connection to their Scalable account.